Ingrid, a site reliability engineer, types on a compact keyboard where the paging keys are awkward to reach. When she reads long answers from Claude, she also wishes she could move a whole screen at once instead of half.

She runs Claude Code in fullscreen rendering, the research-preview mode enabled with `/tui fullscreen`, where the app handles scrolling itself. The default keys are `PgUp` and `PgDn` for half a screen, `Ctrl+Home` for the start of the conversation and `Ctrl+End` for the latest message, but these scroll actions are rebindable. `scroll:bottom`, for instance, is the action that jumps to the bottom.

The set of scroll actions also includes half-page and full-page variants that come with no default binding. Ingrid can assign a full-page variant to a chord she likes, and she can move the existing actions to keys that suit her layout.